**How Claude for legal teams was shaped**

Claude for legal teams, according to Anthropic, was designed with input from in-house teams, law firms and legal tech partners. One way to adapt it is through legal plugins, which combine tools, skills and integrations to tune Claude to an industry. Teams can also drop in their playbooks and guidelines, so that Claude knows their organization and its preferences on day one.